The Candid connector uses AI to identify relevant terms from the Philanthropy Classification System, Candid's taxonomy, based on what the user describes. Given the request "Find nonprofits working on food access in Seattle that are highly transparent," Claude identifies the geographic area and the relevant taxonomy terms. It then filters by location, subject, and transparency seals, which are Candid's Platinum, Gold, Silver, and Bronze levels. The connector is in beta and available on paid Claude plans.